# The Anthropic Admin API: what it manages and where to find it

The Admin API is the part of Claude Platform that administers an Anthropic organization from code. It sends no messages to models. Its endpoints sit under `https://api.anthropic.com/v1/organizations/*`, and they cover these areas:

- members, their roles, and invites
- workspaces and workspace members
- API keys
- rate limit reports, and usage and cost reports
- service accounts and workload identity federation (WIF)
- customer-managed encryption keys (CMEK)

User profiles for end customers are absent from that list because they have an API of their own.

Every Anthropic SDK released on or after August 26, 2026 exposes the Admin API in its beta namespace, as `client.beta.organization`. The `ant` command-line tool groups the Admin API under `ant beta:organization`.

Current SDK releases add endpoints meant for Claude Enterprise organizations. The accessor `.analytics` reaches the Claude Enterprise Analytics API, `.rbac_groups` and `.rbac_roles` reach role-based access control (RBAC) groups and roles, and `.spend_limits` reaches spend limits.

The `.analytics` accessor needs a careful reading, since two different APIs hang from it. Besides the Claude Enterprise Analytics API, it holds the Usage and Cost Analytics API at `.analytics.usage` and `.analytics.cost`. That second API is a separate one, and it serves both Console organizations and Claude Enterprise organizations.

Two older reporting endpoints fall outside SDK coverage: `GET /v1/organizations/usage_report/messages` and `GET /v1/organizations/cost_report`. Both are legacy and both remain supported. No SDK method wraps them, so a program that needs either report makes a raw HTTP request.